**`AllowAnthropicCMEKDecryptExistingData`**

`AllowAnthropicCMEKDecryptExistingData` is the AWS KMS policy statement that lets Anthropic keep decrypting existing data when you replace the policy on a customer-managed encryption key (CMEK) that already protects data. It allows `kms:Decrypt` for Anthropic's role. Its condition must name the compartment ID of every workspace the key is or was attached to.

```json
{
  "Sid": "AllowAnthropicCMEKDecryptExistingData",
  "Effect": "Allow",
  "Principal": {
    "AWS": "arn:aws:iam::915198916910:role/anthropic-cmek-client-us"
  },
  "Action": "kms:Decrypt",
  "Resource": "*",
  "Condition": {
    "StringEquals": {
      "kms:EncryptionContext:anthropic:compartment_uuid": ["<COMPARTMENT_UUID>"]
    }
  }
}
```